In "A guide to the anatomy of effective commerce agents," Anthropic's September 2, 2026 article by Ali Shazal and Matthew Koen, five types of eval case are listed for a commerce agent, meaning an agent that simplifies buying and selling across an online catalog. The five are core requests, context-dependent requests, safety and brand cases, interface evaluations, and requests that belong to multiple capabilities at once.